A chat message arrives for the developer of a warehouse inventory assistant built on Claude. The cloud administrator is making an encryption key for the project and writes, "Which identifier stands for our company at Anthropic? I can't log in there."

The administrator is setting up customer-managed encryption keys (CMEK) with Google Cloud KMS, where the customer creates the key and Anthropic gets access to it. Whoever creates that key needs the Anthropic organization ID, because the key is labeled with it. The value to send is the UUID alone, without the `org_` prefix.

The developer can copy it from either of two places. In the Claude Console it appears on the Organization page, at https://platform.claude.com/settings/organization. In claude.ai it appears on the **Organization and access** page under **Organization settings**. The administrator then writes it in lowercase in the label `anthropic-org-<ORGANIZATION_UUID>`.